**Freshness in Claude for Manufacturing**

Claude for Manufacturing's shared guidance, `absent-is-not-zero.md`, says that "freshness is a headline, never a footnote." Every skill in the Anthropic plugin that reads an export is told to state up front the timestamp of each data source and the time window it covers, because an export that is weeks old and unnoticed is the normal failure. When a system that could have been live is being read from a file, the skill is to name that data as export-sourced.